**If I pause my nightly agent job, does that kill the session that's running right now? And am I locked out of kicking it off by hand?**

Neither happens. Pausing a scheduled deployment in Claude Managed Agents (beta), meaning an agent that starts sessions on a cron schedule, only suppresses scheduled triggers from that moment forward. A session that an earlier run already started carries on with its work. You can also still start one yourself through the `run` endpoint while the deployment is paused. In the Python SDK:

```python
client.beta.deployments.pause(deployment.id)

# Still permitted while paused
run = client.beta.deployments.run(deployment.id)
```

After the pause call, the deployment's `paused_reason` is `{"type": "manual"}`.